**Q: An older tutorial told me to use Roots so my new MCP server knows which folders to work with. Is that still the recommended way?**

Not anymore. Roots was deprecated in revision `2026-07-28` of the Model Context Protocol (MCP) specification by SEP-2577, so a new implementation SHOULD NOT adopt it. The migration path is to pass directories or files in one of three ways: through tool parameters, through resource URIs, or through server configuration. For your server, that could mean a tool that takes the folder as a parameter, or a folder set in the server's configuration.

Roots is still in the specification for now. Its earliest removal is the first revision released on or after 2027-07-28, and existing implementations SHOULD migrate before then. The actual removal is a Core Maintainer decision and may come later.